**Our code-review pipeline on Claude Opus 4.8 has a finder stage, then a dedupe-and-rank stage. Does the finder need to know the second stage exists?**

Yes. Whenever your harness includes a separate verification, deduplication, or ranking stage, tell Claude Opus 4.8 explicitly that its job while finding bugs is coverage, not filtering. A coverage-first prompt includes wording like this:

```text
Do not filter for importance or confidence at this stage - a separate verification step will do that.
```

Moving confidence filtering out of the finding step often helps, and your pipeline is already shaped that way. A second stage isn't a prerequisite, though. Teams with a single-step reviewer can still use the coverage-first prompt, which asks for every issue, including uncertain and low-severity ones, without an actual verification step behind it.